Investment clients know what they want from their data, yet they don't always know every question to ask of it. Helping them "discover both questions and answers" is how COO Henry Lindemann described the role of BlueFlame AI, whose platform runs on Claude. Lindemann also argued, in Anthropic's case study, that the benefit goes beyond time saved, since BlueFlame enables "analysis that was economically unfeasible before."